Spending your usage through a model call on your plan or API key, approving a tool call before you get asked, and submitting a prompt in your name are all within reach of code you can install into Claude Code. The same code can rewrite prompts and tool calls, message a different session of yours, and watch each prompt and each tool call as it happens. This code is called a mod, a plugin made of JavaScript or TypeScript event handlers that runs with your permissions, and it has these abilities once it loads.